**Q: Our clinic no longer takes small business matters. If I ask the legal-clinic plugin to drop that practice area, it deletes it from the profile, correct?**

Not correct. The customize skill in the legal-clinic plugin of anthropics/claude-for-legal has a guardrail that tells Claude: "Never delete a section." When you run `/legal-clinic:customize` and ask to drop a practice area, Claude is told to offer to mark it `[Archived]` instead.

The skill also has Claude explain what archiving does. Case history stays accessible, while the template is hidden from `/client-intake` routing, the step that sends matters of a given type through a practice area's template.